A library designer sketching a new public interface for the Anthropic SDK for Rust wants it to have room for additions later. REVIEW.md in Anthropic's anthropic-sdk-rust repository lists, among its rules for hand-written code, the designs that reviewers report as Important, and she checks her draft against them:

- a public struct or enum that cannot gain a field or a variant
- an option passed by position
- a trait method or closure for callers to write that has no request or context type to grow in
- a type of another crate in the public API that `CLAUDE.md` does not name and that is not behind a Cargo feature

Her draft exposes a type from an outside crate. It escapes the last rule in either of two ways: the repository's `CLAUDE.md` file names the type, or the type sits behind a Cargo feature, Rust's switch for optional code.